**Removing a plugin or managing marketplaces in VS Code**

*Question:* I've used the Claude Code VS Code extension for a while and thought `/plugins` was install-only. I need to drop a plugin I no longer use and sort out my marketplaces. Is there some other command for that?

*Answer:* No other command is needed, because `/plugins` covers more than installation. Type `/plugins` in the prompt box of the Claude Code VS Code extension and the plugins dialog opens. Besides the **Install** action on a plugin's row, that dialog lets you configure plugins, uninstall them, and manage marketplaces. Both of your jobs, removing the unused plugin and tidying up marketplaces, can be done there.